**Conversation #14 got worse after my change and I'm nervous. Should I revert?**

One conversation can't settle it. When you fix a harness for preserved thinking on the Claude API, the feature on models such as Claude Fable 5.2 that keeps `thinking` blocks valid only while earlier history is unchanged, the unit of judgment is the slice: the full set of test conversations that you replay. Never keep or revert on a single conversation's swing, in either direction.

Look at the slice-level results instead. Once the pair diff for the first break is clean, compare the share of conversations with a break and the first-break turn against the previous kept state, and make the decision from those.